**Q: I'm about to try /ux-copy from Anthropic's Design plugin for the first time. What should I have ready to tell it?**

The ux-copy skill asks for four inputs.

- **Context:** which screen, flow or feature the text belongs to.
- **User state:** what the person using the interface is trying to do, and how they are feeling.
- **Tone:** the voice you want. The skill suggests formal, friendly, playful or reassuring.
- **Constraints:** any character limits or platform guidelines that apply.

For a failed payment message, you might say that it appears at checkout, that the user is trying to pay and is frustrated, that the tone should be reassuring, and what the character limit is. The Design plugin is in the anthropics/knowledge-work-plugins repository on GitHub.